**The `id` field of `BetaTunnel`**

`id` is a string field on the `BetaTunnel` object, the Claude API's representation of an MCP (Model Context Protocol) tunnel. It holds the tunnel's unique identifier, and the value is prefixed with `tnl_`. Create Tunnel (`POST /v1/tunnels`) includes it in the response. The Tunnels API is in research preview, requires the `anthropic-beta: mcp-tunnels-2026-06-22` header, and may change without a deprecation period.